**How AWS roles and Google Cloud principals appear in a Claude API cost report**

An AWS role that runs many sessions is treated as a single actor, because the `aws` provider identifies the caller by IAM principal ARN. A Google Cloud caller, under the `gcp` provider, is shown with the IAM principal identifier that Google Cloud reports, which may look like `serviceAccount:<email>`, `user:<email>` or a `principal://...` URI. This provider-side identifier, which can be null, is the `subject` field of a `federated_actor` in Get Cost By Dimension (`GET /v1/organizations/analytics/cost`), a beta endpoint.